A podcast network tracks what each episode costs to research with its Claude API agent. Long episodes have their conversations condensed on the server, and the developer building the cost dashboard assumed that this housekeeping step was free and left it out.

It is not free. Compaction, the server-side summarize-and-continue edit, makes a summarization call, and that call is billed like any other request. It shows under `usage.iterations`, so the dashboard should read that field when it totals the cost of an episode.

Counting it matters when judging whether compaction helps at all, because the feature pays only in sessions long enough to need it. Anthropic's measured runs for the platform docs showed roughly a third off the bill on a long run and no saving on a short one.